Nine days after buying a paid Claude plan, Tomasz, a translator in Kraków, learned that the book project he bought it for had fallen through. He had used Claude for several sample chapters and expected that the money was gone.

His location changes the answer. Customers in the European Economic Area (EEA) and the United Kingdom (UK) may receive a refund within 14 days of purchase, and Poland is in the EEA. Tomasz should look in his Claude Settings, where the option may be available. He shouldn't count on the full price, because these refunds are prorated according to use, and his sample chapters count as use. The window is measured from the purchase, which leaves him five days to act.